Evinova gave a forecast about clinical trials on Anthropic's Claude for Life Science Teams page. It said the clinical trial of 2030 will be designed by AI, managed by intelligent agents and continuously optimized in ways beyond human bandwidth at scale, and that it is building that future now. Evinova also explained why its partnership with Anthropic works: both companies agree that AI in clinical development must be safe, explainable and accountable.